**I assumed the Mollie MCP server only performs account actions like creating payments. It can't help with Mollie's docs, right?**

That assumption is wrong, going by Mollie's listing in the Claude marketplace. Besides handling payments, subscriptions and account data, the Mollie MCP server is described as able to search Mollie's documentation and support library instantly, so that an AI agent can give accurate answers on demand. The listing presents both as functions of the same server: working with the Mollie API, and looking things up in Mollie's documentation and support material. The claims of speed and accuracy are the listing's own.